**Editing upstream options without breaking other tunneled servers**

A change made so that an MCP tunnel can reach an OAuth authorization server also affects every other server on that Claude Enterprise tunnel. Preserve the values those servers depend on, and if an `upstream` key is already present, add to it. Dotted names describe nesting: `upstream.tls.ca_file` means `ca_file` inside `tls` inside `upstream`. In chart values, the whole block sits deeper:

```yaml
gateway:
  config:
    upstream:
      tls:
        include_system_cas: true
```

Docker Compose keeps the equivalent in `config/mcp-proxy.yaml`. These are the proxy settings, which all routes have in common.